**Guideline-generation skill: next steps after saving**

The guideline-generation skill of Tribe AI's Brand Voice plugin tells Claude to offer three follow-ups once the brand voice guidelines have been saved:

1. Walk through the guidelines section by section.
2. Start creating content with `/brand-voice:enforce-voice`.
3. Resolve open questions.

Open questions are the ambiguities that the skill could not resolve during generation, and each one carries an agent recommendation for the team to confirm or override.